# Worked Example: Turning a Concern About Dependency Into Commitments

This example follows an imagined writing teacher, Mr. Reyes, through the ethics exercise in AI Fluency for K-12 Educators, a Claude Academy course.

He begins by weighing three of the concerns that the lesson defines. Bias is the risk that AI reinforces stereotypes, narrow perspectives or existing inequities. De-socialization is the risk that AI crowds out collaboration, human interaction or the building of relationships. Dependency is the risk that students lean on AI in place of thinking they need to do themselves. He picks dependency, because he values students working out their own arguments.

The course holds that a teacher's values already guide their teaching, and that the way to connect those values to AI is to decide what not to delegate and what "useful" means. The first two of the exercise's three commitments capture those decisions. Mr. Reyes writes in his own words:

1. **What I won't delegate:** "I keep final judgment on student essays, relational feedback and any high-stakes evaluation."
2. **When AI is useful:** "AI helps when it lets my students practice, explore ideas or get unstuck, provided it does not deepen their dependency."
3. **What I do when unsure:** "If I can't tell whether a use is ethical, I will pause and consult a colleague."

For the third commitment he drew on two of the four sample responses that the course offers. The other two are reviewing district guidance and piloting cautiously.

His last step is to open the context document that he created in The 4D Framework lesson and add the three commitments to it.